Mei suggests testing her team's porting rules on three small utility files she knows well, since they would translate quickly. A colleague doubts they would reveal anything.

The colleague has the Claude Code Migration Kit on his side. Anthropic's stress-test prompt, `prompts/03-stress-test.md`, picks files "by criteria, not taste," noting that easy files make a clean diff and a useless step. Claude scores candidate files by how many of the rulebook's riskiest sections and gap inventory rows they exercise, then takes the top few, a count set by the placeholder `[3]`.

The selection is written, with its scores and file:line proof, to a report under `migration/stress-test/`. Claude does not commit that report. Commits are denied in-loop by design, so the commit is queued for Mei to make at the gate.